In Anthropic's Small Business plugin, the build-connector skill tells Claude which account a connector should run under. Where the platform supports it, Claude is to create a dedicated integration user, meaning a separate account for the connector, or a scoped token tied to such a user. It should not connect with the owner's own username and password or personal OAuth session. Access tied to the owner's personal login can't be revoked later without locking the owner out of their own account.